`anthropic.BetaVaultCredentialNewParams` describes a credential being added to a Claude Managed Agents vault (the holder of MCP server credentials) in the Go SDK. It has a `DisplayName` wrapped in `anthropic.String` and an `Auth` union whose `OfMCPOAuth` variant carries OAuth details. The vault ID is passed positionally to `client.Beta.Vaults.Credentials.New`.

```go
credential, err := client.Beta.Vaults.Credentials.New(ctx, vault.ID, anthropic.BetaVaultCredentialNewParams{
    DisplayName: anthropic.String("Alice's Slack"),
    Auth: anthropic.BetaVaultCredentialNewParamsAuthUnion{
        OfMCPOAuth: &anthropic.BetaManagedAgentsMCPOAuthCreateParams{
            MCPServerURL: "https://mcp.slack.com/mcp",
            AccessToken:  "xoxp-...",
            ExpiresAt:    anthropic.Time(time.Date(2026, time.April, 15, 0, 0, 0, 0, time.UTC)),
            Refresh: anthropic.BetaManagedAgentsMCPOAuthRefreshParams{
                TokenEndpoint: "https://slack.com/api/oauth.v2.access",
                ClientID:      "1234567890.0987654321",
                Scope:         anthropic.String("channels:read chat:write"),
                RefreshToken:  "xoxe-1-...",
                TokenEndpointAuth: anthropic.BetaManagedAgentsMCPOAuthRefreshParamsTokenEndpointAuthUnion{
                    OfClientSecretPost: &anthropic.BetaManagedAgentsTokenEndpointAuthPostParam{
                        ClientSecret: "abc123...",
                    },
                },
            },
        },
    },
})
```